`messages` carries Claude's earlier reasoning forward in the Claude Messages API when the whole previous response is added to it, thinking blocks included. Thinking blocks are the content blocks from Claude's pre-answer reasoning. In the Python SDK, append `first.content` as the assistant turn, append the new user message, and call `client.messages.create` again.

```python
client = anthropic.Anthropic()
messages = [{"role": "user", "content": "A $120 jacket is 25% off, and I have a $15 coupon. Which should apply first?"}]

first = client.messages.create(
    model="claude-opus-5-6",
    max_tokens=16000,
    thinking={"type": "adaptive"},
    messages=messages,
)

messages.append({"role": "assistant", "content": first.content})
messages.append({"role": "user", "content": "What if the coupon is $30?"})

second = client.messages.create(
    model="claude-opus-5-6",
    max_tokens=16000,
    thinking={"type": "adaptive"},
    messages=messages,
)
```